**Which Zoom docs should I read to put Virtual Agent on my website?**

The Zoom plugin, a partner-built Claude plugin in Anthropic's knowledge-work-plugins GitHub repository, includes a virtual-agent skill with a web reference map. That map lists four core docs for Zoom Virtual Agent on the web, all under `developers.zoom.us/docs/virtual-agent/web/`:

- Get started: https://developers.zoom.us/docs/virtual-agent/web/get-started/
- Chat embed: https://developers.zoom.us/docs/virtual-agent/web/chat/
- Campaign controls: https://developers.zoom.us/docs/virtual-agent/web/campaigns/
- SDK reference: https://developers.zoom.us/docs/virtual-agent/web/reference/

Two of the paths are shorter than their labels: the chat embed page lives at `chat/`, and the SDK reference lives at `reference/`.